The `AGENT = dict(...)` block in `my_agent.py` is where Agent Battle participants iterate: they write the `system` prompt there and run the agent again. Because a full Minecraft run takes 5 minutes, Anthropic's workshop also offers a quicker check with the `--eval` flag. It takes about 30–60 seconds, scores the configuration on a set of single-turn decision probes and reports which ones it gets wrong, with no Minecraft run and no vein luck.

```bash
python3 my_agent.py --eval
```